**If a contract says nothing about assignment, it just transfers automatically, so the integration-management skill files it as no action. Correct?**

That isn't how the skill treats it. In the corporate-legal plugin of Anthropic's claude-for-legal repository, the integration-management skill labels a contract with no assignment clause `silent`, a separate category from `auto-assign`, which covers contracts with no restriction or with explicit permission to assign to affiliates or successors.

For a silent contract, assignment defaults to governing law. The skill instructs Claude to research what the governing law provides by default when a contract is silent on assignment, to cite the controlling rule, and to flag the contract for attorney review. Silent contracts land in Tier 2, not in Tier 4, the tracking-only tier.